Weeks after testing a workout-plan generator, a fitness app developer finds an old session ID in a notebook. He had assumed that each trial run evaporated once the agent finished refining its plan, yet the session is still there when he looks it up with the Python SDK:

```python
session = client.beta.sessions.retrieve(session.id)
```

This is how Claude Managed Agents, which is in beta, is designed. Sessions are stateful resources, and their transcripts persist until the developer deletes them. That includes outcome-oriented sessions, where the agent iterates until a grader finds that a rubric is met. Reaching `satisfied` moves such a session to `idle`; it does not remove the transcript. After the final evaluation he can continue the session as a conversation or start a new outcome, and the session retains the prior outcome's history. To clear out the old trials, he must delete them himself.